**Our deprecation date for separate chat and Cowork is coming up. How do I keep certain people off the combined experience afterward?**

Remove Chat from every custom role those members have. After a Claude Enterprise organization's deprecation date, a custom role member with Chat in any role gets unified Claude, which combines chat and Cowork, so a single role that still includes Chat is enough to grant it. The cost is that removing Chat takes away the member's chat access entirely.

If that is too much, you can leave Chat on and narrow what the member can do. Custom roles can still limit connectors, scheduled tasks, Computer access (reaching the member's computer files, apps, and browser remotely), and Claude in Chrome, the browser extension.